**Making line-based reads and inserts work**

Two parameters of the Claude Messages API text editor tool refer to positions by line: `view_range` on the `view` command selects lines to read, and `insert_line` on the `insert` command sets where new text goes. Using either one successfully depends on how the application formats the file contents that it returns for `view`. The essential step, though formally optional, is prepending a line number to every line in that `tool_result` for `str_replace_based_edit_tool`. Formatted this way, part of a Python file reads:

```text
16: def get_primes(limit):
17:     """Generate a list of prime numbers up to the given limit."""
18:     primes = []
```